**Q: I've built plenty of JSON-RPC services. When an MCP tool fails, I'd expect to send that back as a protocol-level error. Same convention here?**

Not for tool failures. The best practices reference in the mcp-builder skill (anthropics/skills repository) says that an MCP server should report tool errors within result objects, not as protocol-level errors. Your background still applies to the codes, since the same reference says to use standard JSON-RPC error codes. Its TypeScript example shows what an error inside a result object looks like: the tool returns an object with `isError: true` and a `content` array that holds a text item describing the failure.